A systems administrator at a design studio gets a request: three designers liked an AI mail client that a colleague showed them, and they ask him to host one copy on the office server so that everyone can log in.

The app in question is Anthropic's Email Agent Demo, a sample email client powered by Claude and the Claude Code SDK, and he should decline to host it. The demo should only be run locally on a personal machine, for three stated reasons:

- It stores email credentials in plain text environment variables.
- It has no authentication and no multi-user support.
- It is not designed for production security standards.

Separate logins for three designers are therefore not something the demo offers. Each designer who wants to try the Email Agent Demo should install and run a copy on their own personal machine instead.